Reading that big misses count more in linear regression is different from seeing it happen. A student who places an outlier by hand and watches the line pull toward it can grasp the squared-distance weighting directly. The same dragging reveals that how far off a point sits and how much the fit relies on it are separate things. In the Claude Academy regression example on Claude.ai, Claude's interactive scatter shows that distinction through its toggles for residuals and influence.